**Briefing: Evidence Skills by Devkind**

Evidence Skills by Devkind is a plugin with a listing in the Claude marketplace on claude.com. Its maker is Devkind, whose name also forms part of the plugin's title. The plugin supplies Agent Skills for Evidence.dev, and those skills are meant for AI coding agents.

Two labels on the listing describe the plugin's standing, and both apply at once. The first is the mark "Anthropic verified". The second is the word "Unofficial", which opens the plugin's description of its Agent Skills for Evidence.dev. An accurate summary keeps both: the plugin is marked "Anthropic verified", and its skills for Evidence.dev are unofficial ones made by Devkind.

The listing names six subject areas that the skills cover:

1. Charts
2. Inputs
3. Maps
4. Data sources
5. The CLI (command-line interface)
6. Custom components

The full one-line description reads: "Unofficial Agent Skills for Evidence.dev by Devkind: charts, inputs, maps, data sources, CLI and custom components for AI coding agents." The listing's address is https://claude.com/marketplace/plugins/evidence-skills-by-devkind.